**Q: Windows fleet, Edge hardened with Microsoft's security baseline, Claude Desktop on third-party (3P). The Claude in Chrome extension is installed and signed in, yet Claude can't use the browser. What am I missing?**

A: Check the browser policy `NativeMessagingUserLevelHosts`. On Windows, Claude Desktop connects to the Claude in Chrome extension through a native messaging host that it registers for each user. Microsoft's security baseline for Edge disables that policy, and when it's disabled the browser ignores the host, so Claude can't use the browser.

Enabling `NativeMessagingUserLevelHosts` allows the connection. The change isn't limited to Claude Desktop: with the policy enabled, the browser can also use the per-user hosts of other programs.